**Helm gave up, but the work in the cluster didn't**

An auction site's listing-review agents run on self-hosted Claude Managed Agents on Kubernetes. `helm upgrade` exits with a timeout, and the developer's finger is already on the up arrow to run it again.

Hold off. The Job that performs the database migration keeps going after Helm times out, and a fresh attempt restarts any index build that hasn't finished. First look at the migration, with `$server` set in that terminal to the server Deployment's name:

```bash
kubectl -n cma-server logs job/$server-migrate
kubectl -n cma-server get job $server-migrate
```

A log with no sign of trouble can mean that a large database simply needs more time. Wait until the Job finishes, and only then run `helm upgrade` again.